**A leftover secret in your external store**

You deleted a vault credential, the request went through, and yet its secret still sits in your own store. On a self-hosted Claude Managed Agents server, that happens when removal fails on the store's side, since the archive or delete request reports success regardless. The server log records a failed removal with the credential's ID, and removing the secret is then up to you. This case arises with the optional secret manager feature, which keeps new vault credentials' secrets in your secret manager rather than in the database.